**Does the MCP entry in an agent's `tools` list point at the server by URL? I'm writing my first Claude Managed Agents agent in Python.**

It points by name. The URL appears once, in `mcp_servers`, where each entry is a dict with `"type": "url"`, a `"name"` and a `"url"`. The `mcp_toolset` entry in `tools` repeats that name as `mcp_server_name`:

```python
agent = client.beta.agents.create(
    name="MCP Agent",
    model="claude-opus-5-6",
    mcp_servers=[
        {"type": "url", "name": "my-tools", "url": "https://my-mcp-server.example.com/sse"},
    ],
    tools=[
        {"type": "mcp_toolset", "mcp_server_name": "my-tools"},
    ],
)
```

Here `"my-tools"` is the link between the two lists, so if you choose a different name, use it in both places. The call belongs to the SDK's beta namespace. Leave authentication out of the server entry, since credentials go in a vault that the session attaches.